Harvest planning at a vineyard runs as one ongoing chat with Claude, and the history keeps growing. The C# developer has already moved to the beta Messages endpoint but is hunting for a simple on/off switch that shrinks the context.

The setting is a list of edits. In the Anthropic C# SDK, both context editing and compaction (beta features for managing a conversation's context) are configured on the `ContextManagement` property of the beta `MessageCreateParams`. That property takes a `BetaContextManagementConfig`, and its `Edits` list says which edits to apply. Compaction is the edit `new BetaCompact20260112Edit()`, and it travels with its beta flag in `Betas`:

```csharp
using Anthropic.Models.Beta.Messages;

var betaParams = new MessageCreateParams
{
    Model = "claude-opus-5-6",
    MaxTokens = 16000,
    Betas = ["compact-2026-01-12"],
    ContextManagement = new BetaContextManagementConfig
    {
        Edits = [new BetaCompact20260112Edit()],
    },
    Messages = messages,
};
```

The finished parameters go to `client.Beta.Messages.Create(betaParams)`.